A new analyst at a streaming music company has inherited a spreadsheet of numbers and a vague reference to "the subscriptions table". He needs to find that table and see which queries touch it before he trusts anything built on it.

If his company uses Monte Carlo, the Monte Carlo MCP server in the Claude marketplace has tools for this kind of looking around. Its tool list includes search, getTable, getQueriesForTable and getQueryData. As the names suggest, search is for finding things, getTable concerns a single table, getQueriesForTable concerns the queries associated with a table, and getQueryData concerns data about a query. The marketplace listing says the server gives Claude direct access to the user's data & AI observability platform, and the plugin is added through "Add to Claude" at claude.com/marketplace/plugins/monte-carlo.